**The Claude Code sandbox is turned on but can't run on my machine. I excluded a few commands from it in settings, so why am I getting prompts when they write files?**

Those prompts match a change in Claude Code 2.1.309 (October 22, 2026). It covered one specific state: the sandbox is enabled but cannot run. In that state, commands that your settings exclude from the sandbox ask before writing to paths on the sandbox's write list. The unsandboxed fallback is refused there as well, so you can't count on it while the sandbox is enabled and unable to run. Being excluded from the sandbox doesn't exempt a command from this prompt.